**Q: Is "analyze my sales data" a good enough goal?**

It's too vague. Claude Academy's AI Fluency for Small Businesses course advises being specific about what you want to accomplish when you bring business data to AI, and it uses that exact phrase as the weaker example. "Understand why repeat bookings dropped last quarter" beats "analyze my sales data."

The stronger version names a measure (repeat bookings), a change (a drop) and a period (last quarter). The course has you write this goal down before opening an AI tool, as part of a brief that also covers patterns you've already noticed and what a useful output would look like. A clearer brief makes the response easier to evaluate.